A client that drops offline and later needs to pick up where it left off can't rely on ordinary MCP notifications. Those travel only over an open `subscriptions/listen` stream, and because they lack a cursor, anything from the disconnected period vanishes without the client knowing. Resuming from a saved position, and receiving events without holding a connection, are what the Model Context Protocol's MCP Events extension (Beta) adds through its cursors and delivery modes.